**Context window impact of a skill and a subagent in Claude Code**

Skills and subagents affect the context window differently in Claude Code. A skill, which is reusable instructions, knowledge, or a workflow, adds its content to the main context window. A subagent, which is an isolated worker running apart from the main conversation, uses a separate context window. That separate window has its own input tokens and its own output tokens.